**Q: What's the basic mechanism an AI like Claude uses to come up with a reply?**

Prediction. AI models like Claude work by predicting, and a prediction process lies behind every output that the AI produces. That covers whatever response comes back after you send a message, including the brief moment when the AI seems to be "thinking." The word "prediction" can make the process sound simpler than it is, because the mechanism is much more complex than most people would expect. Claude Academy's 5-minute video "What happens when you talk to AI?" breaks this prediction process down.